**Having a tool runner does not imply client-side compaction**

Developers using the Claude API from Java, Go, PHP or C# have a tool runner available, yet cannot ask it to summarize history locally, because client-side `compaction_control` (beta) is unsupported in all four SDKs. They can keep the tool runner and let Anthropic's servers compact the conversation when it reaches a token threshold. That server-side compaction is requested through the `context_management` parameter by including the `compact_20260112` edit.